**What JSON comes back when I list project tag keys for a Claude Enterprise org? I want to mock it in tests.**

A List Project Tag Keys response from this beta Admin API endpoint has a `data` array with one `project_tag_key` object for each tag key (reporting category), plus a `next_page` field. Here is a one-item version:

```json
{
  "data": [
    {
      "type": "project_tag_key",
      "id": "tkey_011CBw5RtN2mKq8sHbYx3LdZ",
      "key": "team",
      "allow_any_value": true,
      "created_at": "2026-11-12T16:40:09Z",
      "archived_at": null
    }
  ],
  "next_page": null
}
```

Besides `type`, each object has `id`, `key`, `allow_any_value`, `created_at` and `archived_at`. One response holds up to 20 tag keys unless you ask for more, so cover the larger case in your tests if your organization has more than 20.